An organization on Claude Platform with neither a bucket for Safety Cases nor access to the Safety Cases API won't get Safety Cases from the Enterprise Frontier Safeguards beta. The bucket isn't mandatory there, but without it that API is the only route. The optional setting is **Safety Case and Transcript storage**, and its value **Not copied to your storage** indicates that Anthropic doesn't copy Transcripts (readable prompt and response copies) and Safety Cases to your storage.